A construction-estimating company limited one agent environment to a short list of supplier hosts and narrowed what a certain role is allowed to do. The team is heading back to 0.18.0 and expects both restrictions to keep working.

They won't be honored there. Self-hosted Claude Managed Agents releases 0.18.0 and earlier ignore the list of hosts that an environment defines for itself. They also ignore any changes made to what a role may do.

When rolling back to one of these releases, the limits have to be enforced somewhere else: in your firewall or your identity provider. This work sits outside the old release's configuration files, so a checklist that covers only those files will miss it. The estimating team adds both the supplier host list and the narrowed role to its rollback plan as changes to make in those outside systems.